A support lead at a software company, Marcus, is drafting a reply with Claude when he notices that the customer's phone number is out of date and their open issue needs a change. Normally he would switch to another browser tab, find the records, edit them and come back.

With the HubSpot integration for Claude, offered in the Claude marketplace, that switch is unnecessary. The integration lets users both search and update HubSpot records without leaving Claude. The record types it names are contacts, companies, deals, tickets and campaigns, and the listing adds "and more." Marcus can look up the customer's contact record and the related ticket, then update both, all from Claude.